Finding out how a Valuecase digital sales room or onboarding space is put together calls for retrieval tools. A summary comes from `get_space_summary`, the content tree from `get_space_content_tree` and an outline from `get_content_outline`. For blocks there are `get_block` and `get_block_types`, while `get_visibility_options` retrieves the visibility options. Claude gains these six tools through the Valuecase App, listed on the Claude marketplace.